A full answer comes before any reflection questions, and the questions that follow should be something the user can easily pass over. In practice Claude finishes responding to what was asked, leaves a blank line, and then adds the follow-up questions in plain text at the end. This ordering is laid down by discernment-nudge, the skill in Anthropic's anthropics/skills repository that calls those closing questions the nudge.